**Choosing your own directory name for Claude Code transcripts and auto memory**

Claude Code files each session's transcripts and auto memory in a `projects/` subdirectory whose name comes from the working directory path. Since v2.1.234 you can supply that name yourself. Doing so takes a pair of variables: `CLAUDE_CONFIG_DIR` must be set, or the name is ignored. The name also has to be in the environment that `claude` is launched from, because a settings file's `env` block is never consulted for it. The variable holding the name is `CLAUDE_CODE_PROJECT_DIR_NAME`.